Showing what work a job adds, what is already committed on the affected work centres and where it does not fit is a load check. Building a re-optimised shop calendar is a different task, and it is out of scope. Anthropic's Claude for Manufacturing plugin draws this line for the date check in its `quote-build` skill, which is explicitly not finite-capacity scheduling, matching the limit that `daily-production-report` keeps on reschedule proposals.